**I added just the SMTP host to our self-hosted Claude Managed Agents config, planning to fill in the rest later. Now the server won't start. Why?**

Email configuration can't be left half done in that way. Three settings are required, and none has a default: `mail.host`, `mail.from` and `mail.recipients`. As soon as you set any `mail` setting other than the password, the server refuses to start unless all three are present. Your `mail.host` line triggered that rule.

Add the sender and at least one address to receive risk detection alerts:

```yaml
mail:
  host: smtp.example.com
  from: cma-server@example.com
  recipients:
    - alerts@example.com
```

The optional settings trigger the same rule. Setting only `mail.port` or `mail.username` also leaves the server unable to start until the three required values are there.